**Our coding assistant sends Claude a huge system prompt plus lots of tool definitions. Is there a way to get those cached before anyone types anything?**

There is, and it's called cache pre-warming. On the Claude API, you send a request that loads the system prompt or tool definitions into the prompt cache before a user triggers a real request. This can reduce the cache-miss latency penalty on the first user interaction, which lowers time-to-first-token (TTFT) in latency-sensitive applications.

The pre-warm call is a Messages API request with `max_tokens: 0` and an explicit `cache_control` breakpoint on the shared content. Send it at application startup or on a schedule. The cache lifetime still applies: with the default 5-minute cache, repeat it at least every 5 minutes to stay warm.